**A complaint about the README, yet the run passed**

Lena, a data engineer, built a small Claude Code plugin for her team. She checked it before committing and saw a finding that the plugin has no README, but the last line said validation passed and her script carried on. She suspected the checker was broken.

It was working as designed. The output of `claude plugin validate` has a part that starts `Plugin directory checks for`. It lists findings, such as a missing README, from a subset of the checks that Anthropic's directory runs on a submitted plugin.

By default these findings leave the verdict line and the exit code alone. They affect both only when you pass `--profile directory`, which requires Claude Code v2.1.305 or later. Lena isn't submitting her plugin, so the passing verdict stands. A clean list also covers only that subset of the directory's checks.